A procurement-analytics startup offers Claude to manufacturers through Amazon Bedrock. It built the bucket for one client's retained conversations from the company's hardened S3 template, and AWS accepted it without complaint. Days later the bucket is still empty.

The template is the place to look. Enterprise Frontier Safeguards (EFS), which delivers retained prompts and responses to storage the customer controls, doesn't work on Amazon Bedrock with two bucket settings:

* An Object Lock default retention
* A bucket policy that denies uploads without an encryption header

AWS accepts a bucket with either setting, yet deliveries to it fail, so acceptance alone proves little. The startup should inspect the bucket for a default retention under Object Lock and for a deny rule tied to the encryption header. An EFS bucket must have neither, whether the platform or its end customer holds it.